**Matter tools in the Brightflag plugin for Claude**

The Brightflag plugin for Claude provides tools for legal matters, which its Claude marketplace listing calls simply "matters" in the tool names. Brightflag is an Enterprise Legal Management platform, and matter data is one of three kinds of data, with vendor and spend data, that the plugin makes available within Claude. These tools concern matters:

```
search_matters
search_matter_attributes
list_matter_categories
```

Two are search tools and one is a listing tool.